# Decision guide: how much tool output should Claude Code show?

Out of the box, Claude Code's transcript shrinks every tool call to a brief summary, for instance the command that Claude ran plus a count of output lines. Choose a control according to how often you need more or less than that.

**You want details only now and then.** Leave the settings alone and press `Ctrl+O`, which flips the entire transcript to the expanded view.

**You want full output for a single session.** Start Claude Code with the `--verbose` flag. For that session it beats both the `verbose` and `viewMode` keys.

**You regularly debug hooks, MCP servers or long shell commands.** Turn on **Verbose output** in `/config`, or set the key in a user, project, local or managed settings file:

```json
{
  "verbose": true
}
```

Each tool call's complete input and output then appears inline as it happens. The default is `false`. If no settings file has the key, a value left in `~/.claude.json` by an older version is used. Be aware that a `viewMode` value, or a sticky selection made with `/focus`, overrides `verbose` in every session.

**You want a fixed starting view.** Set `viewMode`, also allowed in any settings file:

| Value | What the transcript shows |
| :- | :- |
| `"default"` | Truncated tool output |
| `"verbose"` | Full tool output |
| `"focus"` | Your last prompt, a one-line summary of tool calls with edit diffstats, and the final response |

In the terminal, `"focus"` depends on the fullscreen renderer. Once set, `viewMode` outranks the sticky `/focus` selection as well as `verbose`. It is unset by default, and in that case `verbose` and your most recent `/focus` choice decide.